**`ZoomVideoSDKResolution_*` options**

The `ZoomVideoSDKResolution_*` values choose the video resolution in the Zoom Video SDK for Windows. Five are fixed: `ZoomVideoSDKResolution_90P`, `ZoomVideoSDKResolution_180P`, `ZoomVideoSDKResolution_360P` (described as a good balance), `ZoomVideoSDKResolution_720P` (HD quality) and `ZoomVideoSDKResolution_1080P`. The sixth, `ZoomVideoSDKResolution_Auto`, lets the SDK decide, and the video-sdk/windows skill in the partner-built Zoom plugin for Claude recommends it.